Sending "Hello, world" to `claude-opus-5-5` without streaming, with generation capped at 1024 tokens, is the case that Anthropic uses to illustrate the beta Claude Messages API. The cap is `"max_tokens": 1024`, the greeting is `"messages": [{"content": "Hello, world", "role": "user"}]`, the model choice is `"model": "claude-opus-5-5"`, and streaming is off through `"stream": false`. Three more fields, `system`, `thinking` and `tools`, complete this sample request body for Create a Message.